**Unencrypted output from code execution**

When standard output from the code execution tool is passed in unencrypted form to Claude's beta Messages API, it goes in a `stdout` string, next to a `stderr` string and a numeric `return_code`. File references are listed separately in a `content` array, each as a `code_execution_output` entry with a `file_id`. The object that groups these four fields has the schema name `BetaCodeExecutionResultBlockParam` and the type `code_execution_result`, and it sits inside a `code_execution_tool_result` block.